**If I use Proxy Mail QA, does it hand Claude the whole email my app sent?**

No. According to its Claude marketplace listing, the Proxy Mail QA plugin returns only the code or the link from an incoming email, and never the rest of the message. The listing describes three things you get from the plugin: a test email address to use in your app, the code or link the moment the email arrives at that address, and an explanation of why an email didn't come when nothing shows up.